**Q: I've tested caching, effort levels and different Claude models one at a time. Which configuration should I start from when I stack these savings?**

Begin with the cheapest configuration that passes your whole eval, the test set you use to score the agent. The Claude Cookbook's "Cost Optimization on the Claude API" (August 9, 2026) does this when combining cost levers.

In its saved run on a ten-claim insurance eval, that starting point was Sonnet at medium effort with auto caching on. It scored 10/10 in both trials at $0.0500 and $0.0494 per task, while Sonnet at low effort slipped to 9/10 and 8/10. Agent loops are nondeterministic, so a different configuration may come out cheapest in your own runs.